Four days after submitting a change to anthropics/k12-teacher-skills, a district technology specialist has heard nothing. He wonders whether his pull request was overlooked and what has to happen before it goes in.

The repository, which holds the agent skills included with Claude for Teachers, describes its review process in CONTRIBUTING.md. All pull requests require review from at least one maintainer before merging, so his change waits until a maintainer has reviewed it. On timing, the maintainers write: "We aim to provide initial feedback within a week or two." That is stated as an aim, and it refers to the first feedback, not to the merge itself. At four days, the specialist's pull request is still inside the period the maintainers aim for.